Reviewer Ingrid assumed that the Anthropic hosts her sessions reach by default through the self-hosted Agent Proxy were read-only. She wants to confirm that before approving the rollout.

The assumption holds for only some of them. The `claude.com/docs`, `claude.com/blog`, and `claude.com/resources/articles` paths are limited to `GET` and `HEAD` over HTTPS. The Artifact host, `*.frame.claudeusercontent.com`, and the Claude Code documentation host, `code.claude.com`, have no such limit by default, so requests to them can use other methods and carry a body.

To narrow that, Ingrid adds a domain entry to a Claude Tag bundle that limits the host's methods or paths. Sessions that the bundle applies to then get only what her bundles allow for that host, in place of the default access.